# A note to a colleague reading a workflow for the first time

You asked what I look for when a Claude Managed Agents (beta) agent prints the dynamic workflow it wrote for a run. A workflow divides a job into phases and gives work to agents, and each agent runs in its own thread. Keep in mind that printing it costs a paid turn, and that the text is the agent's copy, not a record.

I start with the lists. Take a job whose first phase collects broken links and whose second phase repairs each one. The second phase depends on a list that can be empty, so I find out what the workflow does when the first phase returns nothing.

Next I follow the return values forward. For each value a phase returns, I look for a later phase that uses or checks it. If the repair phase returns a count of failed fixes and nothing afterward reads that count, I flag it.

The third pass concerns independence. A thread has its own conversation history, which makes it easy to assume that two judges can't see each other's work. They can, because all of a run's threads share the session's container and files. When agents are meant to judge independently, their prompts have to keep them from each other's files.

My last pass is a text search. When a rule must reach every agent, I have the system prompt say "state this to every agent word for word". Afterward I search the workflow for the rule's words. A match shows that the rule was passed on, and a missing match shows me where it dropped out.